Priya runs a small tutoring business and has built a Python chatbot that jots down reminders for her staff. Whatever arguments Claude sends, her code passes straight along, and she wants some assurance that each note has the fields and types she expects.

The Claude Cookbook recipe "Note-saving tool with Pydantic and Anthropic tool use", published April 12, 2024, addresses this. It shows how to create validated tools with Pydantic models for type-safe tool use on the Claude API. Tool use means that Claude asks the application to run a named function with specific input. The recipe's example is a client-side tool, one that runs in the developer's own code, named `save_note`. It saves a note with an author and metadata, and Pydantic checks Claude's input against the expected schema. The recipe uses the Anthropic Python SDK with `claude-opus-5-5` and proceeds from setup through model definitions to a test run.